**Which headers does the list-environments call take? I keep seeing a workspace one in some examples but not in others.**

Three headers are documented for the Claude API's beta List Environments endpoint (`GET /v1/environments`), and each is marked optional. `anthropic-version` is a string, `anthropic-beta` is an array of `AnthropicBeta` values, and `anthropic-workspace-id` is a string. The documented examples all send `anthropic-version: 2026-10-21` and `anthropic-beta: managed-agents-2026-04-01`. The workspace header shows up in the Claude Platform on AWS example, as `anthropic-workspace-id: $ANTHROPIC_AWS_WORKSPACE_ID`, while the `api.anthropic.com` example omits it and the Google Cloud (Anthropic managed) example carries the workspace ID in the URL path.